**Inconsistent labels and repeat tickets**

The queue at Samuel's online booking company is messy. Agents label similar problems differently, disagree on what counts as urgent and sometimes work the same issue twice. As queue manager, he wonders whether Claude's support plugin has a method for all of this.

It does, in the `ticket-triage` skill of Anthropic's Customer Support plugin. The skill covers four things: a category taxonomy, a priority framework running from P1 to P4, routing rules and duplicate detection. Each matches one of Samuel's needs. The taxonomy supplies a set of categories, the P1-P4 framework supplies priority levels, the routing rules address where a ticket goes, and duplicate detection addresses repeats. The README's illustrative `/triage` example shows the scale in use, rating an Enterprise customer's blank dashboard "P2 — High (core feature broken, enterprise customer)".